**Q: I assumed "per-message effort" applies to one message and then snaps back. Does Claude Fable 5.2 reset it on the following turn?**

It doesn't reset. Per-message effort is a beta feature, enabled with the `mid-conversation-output-config-2026-07-01` header, that changes the effort level (how much the model thinks) within a conversation while keeping the prompt cache. A change made this way holds until another change replaces it. If you raise Claude Fable 5.2 from `medium` to `high` for one hard step, later turns stay at `high` until you make another change to lower it.

The feature isn't offered on every platform. Where it's missing, send a new top-level `effort` value on the next request, and be aware that doing so can invalidate the cached messages.